Two colleagues at a design agency use an identical script for the bar at the bottom of Claude Code. On Lena's screen, messages from Claude Code appear on the same row as the script's text. On Hiro's screen, those messages sit on a separate row. Lena assumes her copy of the script is broken.

The script is fine. The bar is the custom status line, which displays whatever the command in `statusLine` prints, and the placement of notifications depends on the rendering mode. Outside fullscreen rendering, Claude Code shows notifications on the same row as the status line. In fullscreen rendering, Claude Code gives notifications a row of their own.

Hiro is using fullscreen rendering and Lena is not. If Lena wants notifications kept apart from her status line, fullscreen rendering provides that. On a shared row, a notification that doesn't fit beside the status line moves to a row below.